**Worked example: an actively exploited flaw in an official MCP SDK**

The Model Context Protocol (MCP) project publishes software, its official SDKs included, that is ultimately intended for commercial activities. For the EU Cyber Resilience Act (CRA), the project is supported under the Linux Foundation CRA stewardship framework. This example follows one emergency through that arrangement.

**The reporter.** A developer sees a flaw in an official SDK being used in attacks. She opens a private advisory on the SDK's repository, which is the project's emergency reporting mechanism, and makes the first line unmistakable:

```
This vulnerability is being actively exploited.
```

She does not write to the steward, because reporters must use a private advisory.

**The SDK maintainer.** On reading the report, he immediately notifies a Core Maintainer or Lead Maintainer in `#security-disclosures` on Discord. He does this while he works on the fix, and never as a substitute for fixing it. A severe incident, such as a compromise of the release process, would trigger the same duty.

**The Core Maintainer.** She contacts the Linux Foundation CRA steward at steward@linuxfoundation.org and works with the steward from then on. The project thereby speaks to the steward with one voice, and other maintainers make no direct contact.

**The steward.** The CRA gives the steward short reporting deadlines, beginning with an early warning within 24 hours and a fuller notification within 72 hours.

**The record.** Since this case has an advisory, the advisory notes when the project first learned of the problem and when the steward was notified.